**Auto-join patterns and Claude Tag channel rules**

An auto-join pattern is a channel-name pattern that makes Claude join matching public Slack channels when they're created or renamed. In Claude Tag, the pattern of any channel rule (a rule attaching a bundle to channels by name) is also an auto-join pattern, no matter where the rule was added. The rule grants the bundle but doesn't itself add Claude to channels; that happens only through auto-join patterns or an invite. After adding or changing a rule, check it by starting a new thread in a matching channel.